**Unarchive** brings back an archived Cowork project when your organization deploys Claude Desktop with its own model provider. In that deployment, archiving preserves the project's name, instructions, links, and memory. Find the command on the **Archived** tab of the Projects page. If the organization has turned on the project coordinator, an archived project's chats and tasks can be read but not continued until you unarchive it, which also holds for projects archived in an earlier version.